**Decision guide: is "Introduction to agent skills" the right Claude Academy course for you?**

"Introduction to agent skills" is a Claude Academy course about Claude Code. It shows how to use skills, which are written guidance that Claude Code reads automatically when a request matches, to teach Claude Code your standards once and have them applied consistently. The situations below help in deciding whether to take it.

*You have never written a skill.* The course fits. It begins with your first SKILL.md, the file in which a skill is written.

*You have written a skill or two and want a team-level setup.* The course also fits, because it continues past the first file to a full skills-based workflow. That workflow has three aims: keeping Claude consistent, keeping it context-efficient, and keeping it aligned with your team's standards.

*You are unsure whether a skill is the right tool at all.* One of the learning goals addresses this directly. The course teaches how to choose among five options for a given use case in Claude Code: skills, CLAUDE.md, subagents, hooks, and MCP servers.

*Your time is limited.* Plan for about 1 hour, spread over 6 lessons.

*You want a badge to show that you finished.* This course will not provide one. It awards no completion badge.